The Models API can tell code on the Claude API whether a model handles async tools before any message is sent: read the model's `capabilities.async_tools.supported` value. The check matters because a model older than Claude Opus 4.8 returns a 400 error for a Messages API request that includes the wait tool, a running result (a `tool_result` with `status: "running"`), or a late result (a later `tool_result` for the same call). Use it in particular for a model that is newer than the documented list of supported models.